**Q: Our app's Claude responses feel slow. Before I rewrite anything, could the model I picked be part of it?**

Yes. Choosing the Claude model that matches your specific need is one way to reduce latency, which is the time a response takes. A reference answer in the Claude Cookbook's guide on retrieval augmented generation (July 2024) explains why: Anthropic offers different Claude models with varying capabilities and performance characteristics, so the one you select sets the balance between speed and output quality. Look at what your task actually requires, then pick the model that fits it. Since the choice affects output quality as well as speed, consider both when you compare models.